# Shared and sector-specific metrics in the earnings-preview skill

Anthropic's `earnings-preview` skill belongs to the earnings-reviewer agent plugin in the anthropics/financial-services GitHub repository. It is designed for use ahead of a quarterly report, to identify what will move a stock and to prepare positioning notes and bull/bear scenarios. Its company-specific "what to watch" framework has two layers, one financial and one operational.

The financial layer is a single list with no split by sector. It compares total and segment revenue with consensus, EPS (earnings per share) with consensus, and forward guidance with consensus. It also covers free cash flow and asks whether gross, operating and net margins are expanding or contracting.

The operational layer differs by sector:

| Sector | Operational metrics |
|---|---|
| Tech/SaaS | ARR, net retention, RPO, customer count |
| Retail | Same-store sales, traffic, basket size |
| Industrials | Backlog, book-to-bill, price vs. volume |
| Financials | NIM, credit quality, loan growth, fee income |
| Healthcare | Scripts, patient volumes, pipeline updates |

In this table, ARR is annual recurring revenue, RPO is remaining performance obligations, NIM is net interest margin, and scripts are prescriptions.

Tech/SaaS and Financials each have four listed metrics, while Retail, Industrials and Healthcare each have three. A preview for a SaaS company and a preview for a bank would therefore both check revenue, EPS, margins, free cash flow and guidance. They would part ways on the operational layer, where the first tracks ARR, net retention, RPO and customer count, and the second tracks NIM, credit quality, loan growth and fee income.